`https://api.anthropic.com/v1/organizations/*`, `client.beta.organization` and `ant beta:organization` are three entry points to Anthropic's Admin API, which manages an organization. The URL serves raw HTTP requests. The accessor exists in every Anthropic SDK, in releases from August 26, 2026 on. The command group belongs to the `ant` CLI. The legacy usage and cost reports are not in the SDKs and have to be called over raw HTTP.